To give engineers across the whole organization the same AI models without locking them into a single coding tool, Delivery Hero centralized model access on Google Cloud, where Claude and other models are offered as a managed service. All Google Cloud models were then offered to engineers, hooked up to whatever tools they used, through a proxy called LiteLLM. According to Rodrigue Schäfer, Delivery Hero's Vice President of Platform, the arrangement allows the company to adopt the newest models, which could otherwise mean a wait of several months.